**"Is not valid for model": the fix that preserves the token**

```text
fallback_credit_token: is not valid for model `{model}`
```

This error from Claude's fallback credit beta (`fallback-credit-2026-07-01`) puts the retry's model in place of `{model}` and means that it isn't a permitted fallback model for that refusal. Switching the retry to one of the permitted fallback models keeps the token in play. The alternative, dropping the token, gives up the credit.